**Briefing: shell access, MCP setup and outside accounts in AgentMail**

*Subject.* The AgentMail plugin in the Claude marketplace, which supplies an agent with an email address of its own.

*Contents of the plugin.* Six components are included. By name they are `agentid`, `agentmail-cli`, `agentmail-mcp`, `agentmail`, `agentmail-toolkit` and `agent-email-patterns`. This briefing describes the first three.

*Running mail from a shell.* The `agentmail-cli` component works with the official AgentMail CLI, or command-line interface. It is intended for moments when a user asks for commands. Those commands can list or create inboxes, read or search mail, send a message or reply to one, and manage drafts.

*Connecting a client.* AgentMail has a hosted MCP (Model Context Protocol) server, and `agentmail-mcp` is the component for configuring it or troubleshooting it. Five clients are named: Claude Code, Claude.ai, Codex, Cursor and ChatGPT. Another client also qualifies if it is a Streamable HTTP MCP client. Questions about installation, OAuth or API-key headers go to this component.

*Accounts at other services.* With AgentID, an agent can be given accounts at third-party services, and `agentid` is the component that creates them. An AgentMail inbox serves as the agent's identity for this purpose. The same component shows, for each inbox, where an account already exists.

*Routing three sample requests.* A request for a shell command that searches mail belongs to `agentmail-cli`. An OAuth problem while setting up the hosted server in Cursor belongs to `agentmail-mcp`. A question about which services an inbox already has accounts with belongs to `agentid`.